A fitness coaching app has two ways of talking to Claude from C#: the regular one and the beta path of the Anthropic C# SDK. When a user reports a sore knee partway through a chat, the app inserts a new instruction to suggest only low-impact exercises. That works in the regular code, and the developer now needs to know which type to reach for when porting the logic to the beta calls.

The inserted instruction is a mid-conversation system message, meaning a system instruction placed among the conversation's messages while the top-level `System` value is left untouched. Its type depends on the path. Regular calls such as `client.Messages.Create` use `SystemMessageParam`:

```csharp
messages.Add(new SystemMessageParam { Content = "Suggest only low-impact exercises." });
```

The beta path has its own counterpart, `BetaSystemMessageParam`, which takes the place of `SystemMessageParam` in the ported code.